To repair in-app Entra ID sign-in for Claude Code, an admin enters the app registration's **Directory (tenant) ID** as **Entra ID tenant ID** and fills in **Entra ID client ID** on the Enterprise Admin Console **Connection** page. To repair in-app Google sign-in, the admin supplies **Google OAuth client ID** and **Google OAuth client secret**, then reviews **Google OAuth scopes**. The message `one of these is missing, too long, or can't be used` tells which applies: it names `tenantId, clientId, authFlow` for Entra ID and `clientId, clientSecret, scopes` for Google.